# Worked example: matching an estimating request to Verisk XactRestore tools

Verisk XactRestore is a Claude marketplace plugin that connects Claude to Verisk's XactRestore, so that restoration and remodeling professionals can build and refine estimates by describing the work. Its listing says Claude can create rooms, add and adjust line items (the individual entries of an estimate), apply Quick Estimates and surface pricing details inside XactRestore workflows.

Suppose a remodeling contractor describes work in two similar bedrooms. The parts of that request can be matched to the plugin's tools by their names.

**Setting up the rooms.** SearchEstimateGroupsRoomsAreas is named for searching an estimate's groups, rooms and areas. A first bedroom corresponds to CreateEstimateRoomOrArea, and a copy of it for the second bedroom corresponds to DuplicateEstimateRoomOrArea.

**Finding and pricing the work.** SearchConstructionLineItemsCatalog is the catalog search. GetConstructionLineItemPricing is named for an item's pricing, and GetConstructionLineItemAvailableActivities for its available activities. Placing items in the estimate matches AddConstructionLineItemsToEstimate.

**Refining the estimate.** The contractor then describes some corrections. A change to a room matches UpdateEstimateRoomOrArea. For line items, SearchConstructionLineItemsInGroup is named for searching within a group, and UpdateConstructionEstimateLineItems for changing items.

**Archiving.** If the second bedroom leaves the scope of work, ArchiveEstimateRoomsOrAreas is the archive tool for rooms and areas, and ArchiveConstructionEstimateLineItems is its counterpart for line items.

This example touches all five of the plugin's room and area tools and all seven of its construction line item tools. According to the listing, contractors stay in control of every change.